`vaultIDs` is the argument of `$client->beta->sessions->create()` through which a Managed Agents session gets MCP credentials in the Claude PHP SDK. It takes an array of IDs of vaults, the stores that hold credentials for MCP server URLs. The beta call below identifies the agent by ID and version with `BetaManagedAgentsAgentParams`, a class that is in `Anthropic\Beta\Sessions` and not in `Anthropic\Beta\Agents`.

```php
use Anthropic\Beta\Sessions\BetaManagedAgentsAgentParams;

$session = $client->beta->sessions->create(
    agent: BetaManagedAgentsAgentParams::with(
        id: $agent->id,
        version: $agent->version,
    ),
    environmentID: $environment->id,
    asyncTools: ['type' => 'enabled'],
    vaultIDs: [$vault->id],
);
```